**Q: Our team exports Claude Code events and metrics with OpenTelemetry, and we'd like to test Code Mode on a big refactor. The session says `OpenTelemetry is on` and won't enable it. What are our options?**

There are two, and the choice depends on whether you need the export. Code Mode, for context, is the experimental feature where Claude writes JavaScript that makes its tool calls.

To keep events and metrics flowing, update Claude Code and meet Code Mode's telemetry settings requirement.

To stay on your current version, you have to work without OpenTelemetry export. Unset these two variables:

```bash
unset CLAUDE_CODE_ENABLE_TELEMETRY
unset ENABLE_BETA_TRACING_DETAILED
```

In both cases, start a new session afterward. If Code Mode is still unavailable, `/status` shows the current reason.